The Schwab Advisor Services connector gives Claude read-only access to information available through Schwab Advisor Center. Position details, transaction information and alerts are among the kinds of information that its listing names, followed by "and more." The connector respects the user data access permissions that the advisor's firm has established, so what it retrieves for a user stays within those firm-set permissions.